**Fallback-written turns are not stored on a thread**

A fallback model's turn is delivered but never saved to a message thread. Message threads, a Claude API beta, hold a conversation on the server, and each thread keeps a single model. When server-side fallback hands a request to a different model, the response reaches you in the normal way. Its `id`, however, can't serve as the starting point of a continue request, so it doesn't belong in this field:

```json
"thread": {"type": "continue", "previous_message_id": "<previous id>"}
```